**How does a Claude Code mod run something every second and then stop? I'm thinking of a `/countdown` command.**

Start a repeating timer with `$.clock.every(1000, callback)`, keep the value that it returns, and call `timer.cancel()` to stop it:

```javascript
export function register(on) {
  on('command.run', { command: 'countdown' }, async ($, e) => {
    let left = Number(e.args)
    const timer = $.clock.every(1000, () => {
      left -= 1
      if (left === 0) {
        timer.cancel()
        $.ui.toast('Time is up')
      }
    })
    return {}
  })
}
```

`e.args` is the text typed after `/countdown`, here a number of seconds. At zero the hook cancels the timer and shows a toast with `$.ui.toast`. Returning `{}` prints nothing in the transcript. This code holds only the hook that handles the command, and it doesn't register the command.